An organization that deploys both Claude Code and Claude Desktop can serve the two clients from one Claude apps gateway. Claude Desktop signs in through the gateway's device-code flow, finds the OAuth issuer from a single URL, and fetches its configuration from that URL's response. The URL is the gateway's `listen.public_url` value followed by `/user/bootstrap`, and it goes in the `bootstrapUrl` key of Claude Desktop's managed configuration. This works once the gateway server runs Claude Code v2.1.203 or later and the matched policy opts in with a `desktop` key.